"Behind the model launch: What customers discovered testing Claude Opus 4.6 early" is an Anthropic article published on February 9, 2026, in the Perspectives category. It describes how four companies, Harvey, bolt.new, Shopify and Lovable, tested Claude Opus 4.6 during their early access period, the short window between pre-production access and public launch. The piece covers the approaches each team took, the breakthroughs they found and what they learned before anyone else.